**When an agent has to read outside text and still take action**

Some jobs on Claude Managed Agents (beta) combine both hazards, such as a support agent that reads tickets and then looks up orders. One goal is to keep the credential and input checks in your own application, which leads to a single narrow custom tool like `lookup_order`. Another is to separate web reading from changes to files or records, which leads to a multiagent session with a lead, a fetcher and a writer. A third is human review of every call, which is achieved by setting the powerful tool's permission policy to `always_ask`.